**Novel findings in the launch-review skill**

The launch-review skill in Anthropic's product-legal plugin (claude-for-legal GitHub repository) uses the word "novel" for a finding that is not in the company's risk calibration table, the table of patterns that are usually FYI, usually require work or usually block. For such a finding the skill tells Claude to say so explicitly, with this wording: "This doesn't match any pattern in the calibration — needs a human call."